A personal MCP server added through `claude_desktop_config.json` or an extension might not turn on in Claude Desktop from version 6.28899.2 (2026-11-19) because of its name. The names need not be identical: `acme` collides with `acme (prod)`, and `Acme-Tools` collides with `acme_tools`. The person's server was kept off whenever its name matched, exactly or in this similar way, a server in an organization plugin or one that administrators listed in `managedMcpServers`.